**Q: I'm new to design reviews and a bit puzzled. Anthropic's design-critique skill starts with something about "2 seconds". What is being judged in that short a time?**

You are seeing the First Impression check, the first of five dimensions in the skill's critique framework. It covers the first 2 seconds of looking at a design. The check asks what draws the eye first, and whether that is the correct element to draw it. It also asks what the emotional reaction is and whether the purpose of the design is immediately clear. The skill is part of the Design plugin in Anthropic's anthropics/knowledge-work-plugins repository, and its framework continues with Usability, Visual Hierarchy, Consistency and Accessibility.